Noor manages workplace tools at an engineering company and is writing an internal guide. One question stumps her: when an old chat goes away, what happens to the things Claude distilled from it? Her company is on an Enterprise plan with Claude's legacy memory experience, still used by a small number of Team and Enterprise organizations.

Two kinds of data are involved. Chat summaries are stored alongside conversation data and follow the organization's existing data retention policies; deleting a conversation deletes its summary too.

The memory synthesis, Claude's digest of key insights across chat history, is stored with encryption at rest and is tied to the underlying conversations. It updates accordingly as conversations are deleted or, on Enterprise plans, as they expire under a custom data retention period.